**Errors from `claude-opus-4-1-20250805`**

Code that sends Claude API requests to `claude-opus-4-1-20250805` has received errors on all of them since August 5, 2026. The recommended fix is moving to Claude Opus 5, while the External Researcher Access Program is the route for researchers to ask for continued access. The cause of the failures is the retirement of Claude Opus 4.1, the model behind that ID.